A wedding seating planner stores chats in its own format. Before each follow-up request, a cleanup function keeps Claude's readable text and discards the rest, including pieces like this one:

```json
{"type": "thinking", "thinking": "", "signature": "EosnCkYICxIMMb3LzNrMu..."}
```

That piece is a thinking block from the Claude Messages API. Its text is empty because thinking is hidden by default, but its signature is an encrypted copy of the full reasoning that Claude can pick up in a later turn. Dropping it loses the work on who sits where.

The fix is to add Claude's whole response to `messages` with its thinking blocks included. They go back unchanged, and that covers the empty ones too. The rule tightens once the planner gives Claude a guest-list lookup tool: when the app returns tool results, the thinking blocks are required.